**Building the image that moves files for a lab-report agent**

A materials-testing startup wants its agent to read instrument exports and write summary reports that customers can download. Its self-hosted Claude Managed Agents sandboxes run on Kubernetes, and the operator has built the other images but has nothing yet that moves files into or out of a pod.

File copying for the Files API (in preview on self-hosted servers) uses an extra container with its own image, `cma-filesync`, which you build and push yourself. Work in the top directory of the archive for the release that is currently running. Give `$REGISTRY`, `$TAG`, and `$PLATFORM` the same values that were used for the other images, then run:

```bash
docker buildx build --platform "$PLATFORM" -f kubernetes/filesync/Dockerfile -t "$REGISTRY/cma-filesync:$TAG" --push .
```

After this push, the remaining steps are enabling copying in the sandbox values file and upgrading the sandbox chart.